Whether Claude for Government refuses a request under tenant restrictions depends on two questions, asked anew for every request. Does the request carry an allowlist of tenants? If it carries none, it is not restricted. If it does, is the authenticated user's tenant on that allowlist? A tenant left off the list means refusal. The allowlist that Claude for Government reads for this comparison is the value of the `Anthropic-Allowed-Tenant-Ids` header, supplied by the agency's network appliance.